`put-project-data-retention-storage` and `put-trusted-access-program-project-enrollment` are the two `aws bedrock` commands that finish onboarding an end customer to Enterprise Frontier Safeguards (EFS) on Amazon Bedrock. EFS keeps retained Claude prompts and responses in customer-controlled storage. A platform, meaning a company that serves Claude to its own customers, runs both against that customer's Bedrock project. The first command saves the bucket and key on the project. The second, which comes after it, enrolls the project in EFS:

```bash
aws bedrock put-trusted-access-program-project-enrollment \
  --program-identifier anthropic-efs \
  --project-identifier "$PROJECT_ID" \
  --opt-in enabled \
  --region us-east-1
```